Front-end developer Saoirse needs her automated Claude job to run on version 20 of her JavaScript runtime. She has searched the list of inputs and found nothing about versions there.

The Claude Code Base Action, which runs Claude Code in GitHub Actions workflows, takes the Node.js version from an environment variable named `NODE_VERSION`. It is set in the step's `env` block, and it defaults to '18.x'. Values look like '18.x', '20.x' or '22.x'.

```yaml
- name: Run Claude Code with Node.js 20
  uses: anthropics/claude-code-base-action@beta
  env:
    NODE_VERSION: "20.x"
  with:
    prompt: "Your prompt here"
    anthropic_api_key: ${{ secrets.ANTHROPIC_API_KEY }}
```

Caching is handled separately, by an input. `use_node_cache` enables Node.js dependency caching for projects with lock files, and it defaults to `'false'`. Saoirse's project has a lock file, so she can turn it on in the `with` block.